# How to preview an agent's reply while it is being written (Amazon Bedrock, beta)

This procedure applies to Claude Managed Agents sessions on Amazon Bedrock, using the beta Claude API.

**1. Open the stream and request deltas.** The Stream Events endpoint, `GET /anthropic/v1/sessions/{session_id}/events/stream`, sends the events of the session named by `session_id` as server-sent events. Add the optional `event_deltas[]` query parameter to also receive deltas, which are previews sent while an event is being produced and before the event itself arrives. Repeat the parameter for each event type you want:

```
GET /anthropic/v1/sessions/{session_id}/events/stream?event_deltas[]=agent.message&event_deltas[]=agent.thinking
```

The accepted values are `agent.message` and `agent.thinking`. You get previews only for the types you list, and they arrive as `event_start` and `event_delta`.

**2. Treat the two types differently.** Requesting `agent.message` streams `content_delta` fragments, which you can show as they come in. Requesting `agent.thinking` gives only a start signal, telling you that the agent has begun extended thinking. The `agent.thinking` event itself concludes that preview.

**3. Replace the preview with the final event.** Deltas are best-effort, so do not keep the assembled fragments as your record of the reply. When the final event is produced, it carries the complete content.

**4. Close previews that never finish.** If a model request ends early because of an error or an interrupt, no final event is produced. The request's terminal `span.model_request_end` closes the preview in that case, so end your in-progress display when it arrives.